**Checking whether the prompt cache is being used**

Nadia maintains a Python expense bot built on the Claude Agent SDK and wants proof that its long system prompt isn't processed from scratch on every call. The SDK caches the system prompt and tool schemas automatically after the first call, and the evidence is in the `usage` dictionary of the final `ResultMessage`, the event that closes a run. Because `receive_response()` guarantees that `ResultMessage` is the last event yielded, she can collect the stream and read the last item. Here `expense_options` is her `ClaudeAgentOptions` object.

```python
async with ClaudeSDKClient(options=expense_options) as client:
    await client.query("Coffee, $6")
    messages = [m async for m in client.receive_response()]
usage = messages[-1].usage or {}
print(usage.get('cache_creation_input_tokens', 0))
print(usage.get('cache_read_input_tokens', 0))
print(usage.get('input_tokens', 0))
```

The three keys report cache writes, cache reads and input tokens. The `or {}` and the default of `0` keep the code working when a value is missing.